An HR director wants to use AI to track how staff spend their working hours. No customer will ever see it, so he assumes that AI rules do not reach it and tells the legal team there is nothing to review.

The `aia-generation` skill in the ai-governance-legal plugin of Anthropic's anthropics/claude-for-legal repository warns against that assumption. When choosing a risk track for an AI impact assessment, it notes that many regimes distinguish by risk tier, affected population and decision consequentiality, and it has Claude research the specific criteria for each regime in the company's regulatory footprint. The skill adds that most regimes treat employee data as personal data and employee monitoring as consequential. Its instruction is plain: "don't assume internal-only systems are out of scope." His tool involves both employee data and monitoring.